**On call, and the tagging service is throwing `404` on everything it sends to Claude's project tags endpoints. What's the first thing to run?**

List your organization's tag keys, reusing the service's exact Admin API key and headers. If that call also returns `404`, the endpoints aren't available to the request, and there are three causes to check:

* **Missing beta header.** Project tags are in beta, and every request needs `ce-project-tags-2026-10-09`.
* **Wrong organization.** The key belongs to a parent organization. Use one from the organization that holds the projects.
* **No access.** Your organization doesn't have access to project tags.

Keep the key and headers identical for the test, since a different key or an added header could hide the problem.